**Q: During the Claude Code Migration Kit's stress test, what does Claude do about `.claude/settings.json`?**

Claude checks the file but never installs or overwrites it. `prompts/03-stress-test.md` describes three outcomes:

- **The file is missing.** Claude stops and waits until you install `templates/settings.json`, or until your explicit waiver is recorded in the deviation log.
- **The file exists and has deny rules for this migration's expensive commands.** Claude proceeds silently.
- **The file lacks deny rules entirely, or Claude can't tell whether you sanctioned its contents.** Claude halts and asks.

This is the first of two checks that the prompt requires before any fan-out of work.